Claude Code's `headersHelper not run` message, shown when an MCP server's `headersHelper` shell command is skipped for lack of saved folder trust, has two fixes. Run `claude` in the folder the message names, accept the trust dialog, and run the `-p` or SDK command again. Alternatively, set the entry in `~/.claude.json` by hand, using the exact `projects` key the message prints:

```text
projects["/Users/you/project"].hasTrustDialogAccepted
```

Trusting a parent folder doesn't satisfy the check, and neither does a `-p` or SDK session.